**Sending two revocation targets in one call**

Putting both `token` and `connection_id` in one revocation request is refused in Claude Platform OAuth (beta), because exactly one of `token`, `connection_id`, and `user_profile_id` is allowed. Omitting all three, sending a malformed ID, or putting a credential in the query string fails the same way. So does a user profile with more connections than one request can handle, which may be left partly revoked until you send each remaining `connection_id`. Like most refusals from this endpoint, these return HTTP 400 and JSON with `error` and `error_description`; the `error` is `invalid_request`.